# The Design Stage in Anthropic's AI-Native SDLC Playbook

Anthropic's "The AI-native SDLC playbook," written by Louis Claxton and dated August 21, 2026, merges requirements and design into one session with Claude. The input is `intent.md`, a markdown proto-spec stating what is wanted, why, and under which constraints. The output is `spec.md`, a requirements and design spec for engineers. The product owner runs the session with the organization's skills loaded; these hold its brand, security, compliance and UX policies. The playbook's sample prompt reads:

```
Read the attached intent.md and produce a requirements and design spec for integrating it into our existing codebase. Apply the skills available to you so the plan conforms to our brand guidelines, security policies and UX standards. Document the spec fully as spec.md, ready to hand to the engineering team. Describe clearly any areas of concern, especially where you cannot satisfy contradicting policies.
```

Because the skills constrain the spec as it is drafted, the policy currently in force is applied at writing time instead of surfacing in a review weeks afterward. Version control keeps three things on record: the spec, the prompt behind it, and the skill versions that applied. The product owner signs the spec off and sends each flagged concern to the named owner of that policy.

Two indicators track the stage. The leading one is the gap between the `intent.md` and `spec.md` commits for one change, set against the old requirements-plus-design cycle. The lagging one is requirements rework once build has begun: the number of `spec.md` commits dated after that change's first `plan.md` commit, which git log gives directly.

An accepted spec passes to Stage 3, Build, whose stated principle is that nothing is implemented without an accepted plan, institutional knowledge becomes files the agent reads, and guardrails run as code rather than as habits.